An engineer building a Windows desktop assistant for furniture designers keeps a growing list of chat messages and posts all of it to the Claude API on every question. She wants to send only what is new. Message threads, a beta feature of the Messages API, keep the conversation on the server for a short time, and the C# SDK (`Anthropic` 13.2.0 or later) has a helper that manages them:

```csharp
var thread = client.Beta.Messages.Thread(new ThreadCreateParams { ..., Messages = [] });
await thread.Send(...);
```

Two details matter in C#. `Thread` is an extension method in `Anthropic.Helpers.Beta`, so that namespace must be imported. `Messages` is required on `ThreadCreateParams`, so it is set even when empty. The helper adds the `message-threads-2026-08-12` beta header and holds the full conversation in memory only. A design session that must survive an app restart needs its own saved copy.